Breaking change analysis, file sensitivity classification and rule-writing are Semgrep features that Anthropic's case study lists as powered by various LLMs, including Claude. Breaking change analysis checks dependency upgrades and automatically creates upgrade PRs (pull requests) that tell developers whether the version bump is safe or they need to refactor. File sensitivity classification assesses how critical files are, elevating issues in high-risk components like auth or payments over low-risk ones. Rule-writing produces deterministic Semgrep rules from natural-language instructions.